Marta, who maintains a research agent for a market analysis team, sent an update containing one new skill. Afterwards the agent's two older skills were gone, although a metadata key that she added the same way had left the other keys alone.

Both results are the defined behavior of Update Agent in Claude Managed Agents (`POST /v1/agents/{agent_id}`, beta). Five body parameters are full replacements: `tools`, `mcp_servers`, `skills`, `multiagent` and `execution_identity`. Whatever is sent for one of them takes the place of the stored value entirely, with no merging. To add a skill, Marta has to send the complete list, meaning the old skills plus the new one. Omitting the field preserves it.

The `metadata` parameter works differently, because it is a patch. A key set to a string is upserted, and a key set to null is deleted.